**Requesting Claude's reasoning as an output field can get a request declined**

A developer who wants to log how an answer was reached might add a schema field asking Claude to write out its reasoning. With structured outputs on the Claude API, such a field can produce a refusal for reasoning extraction: `stop_reason: "refusal"` with the category `reasoning_extraction`. Three remedies apply: drop the declined turn, reword it, or clear the history. A switch to a fallback model is ruled out here, just as it is for `general_harms` refusals.